HTML, JS and WASM responses all need inspecting when a developer debugs cross-origin isolation in a Zoom Meeting SDK Web app. Looking at the HTML response alone does not complete the check, because the required headers should be verified on all relevant responses. The instruction closes the debug checklist in "Web: SharedArrayBuffer and Gallery View", a reference from the partner-built Zoom plugin for Claude in the anthropics/knowledge-work-plugins repository.